Lena is a sales engineer who was given edit access to her account executive's deck in Claude Slides, the feature for sharing and editing decks inside Claude. She wants the architecture slide reworded and the next-steps slide reordered, and she isn't sure whether she has to send her notes back to the deck's owner.

With edit access she has two routes. She can change a slide herself, or she can leave a comment on it asking Claude to make the change. Her manager, added the same way, has the same options.

If a comment gets no response from Claude, the fix is to copy the comment and paste it into the chat where the deck was originally built, so Lena passes her unanswered note to the account executive who started that chat.